Songwriters using a lyric-drafting app on Claude Fable 5.2 constantly ask for another take, jump back to a saved verse, fork a draft or reword what they just typed. The developer fears these buttons endanger the model's earlier reasoning and considers removing them.

They can stay. Preserved thinking checks each `thinking` block against the system prompt, tools and messages before it. A retry, regenerate, rewind, restored checkpoint, branch, or an edited and resubmitted latest turn leaves that compared prefix unchanged. All are Tier 0 and need no fix.

The real trouble is in the app's error handler, which strips content from a failed request, resends it, and never records having done so. An unrecorded strip-and-retry is a Tier 4 cause, as is a missing predecessor. Neither has a workaround; the handler must stop doing it.